**Q: I want to write a piece for a newspaper's opinion page. My guess was to use Content Studio's blog skill since it's the long-form one. Is there a better fit?**

There is a dedicated skill for that: `write-opinion`. In TechWolf's Content Studio plugin, it writes or develops an opinion piece, which its description on the Claude marketplace labels "opiniestuk/op-ed."

The listing says to use `write-opinion` when asked to write opinion articles, newspaper pieces, or similar long-form opinion content, so a newspaper column falls under it directly. The blog skill, `write-blog-post`, is intended for blog content. If you still need a subject, the plugin's `brainstorm-opinion` skill generates opinion piece ideas from LinkedIn posts of the last 30 days.